A vineyard's tasting-notes generator runs on Claude Platform, and its developer drafts a neat diagram: one bucket for the encrypted data that nobody on the team can open, another for the readable items that staff go through. A test save in the settings goes through cleanly.

A clean save proves little here. In Enterprise Frontier Safeguards (EFS, in beta), a workspace can use two settings. **Sealed Safety Data storage** receives prompts, responses and model reasoning encrypted in Anthropic's format. **Safety Case and Transcript storage** receives Safety Cases and Transcripts, the readable copies of a prompt and response. When the second setting names a different bucket, that bucket might not receive Transcripts and Safety Cases, even though the save succeeded. The developer should redraw the diagram with one bucket and select it under both settings.